Building a knowledge graph used to require training a named-entity recognizer for the domain and a separate classifier for relations, then maintaining both as data shifted. With Claude, a developer defines the desired entities and relations as a Pydantic schema in Python and sends each document in a single request. Nothing is trained; the schema does that job. The Claude Cookbook guide "Knowledge graph construction with Claude" implements this with a structured-output call to `claude-haiku-5-5`.